An upstream MCP server, in the context of MCP tunnels on Claude Platform (research preview), is a server that the tunnel's proxy routes requests to, configured under `routes` as a subdomain mapped to a URL. Once it is reachable through the tunnel, it can be attached in either of two places: to a Managed Agent or to the Messages API.